Turning on video and audio in a prebuilt Zoom video session takes two entries, `video: { enable: true }` and `audio: { enable: true }`, inside an object called `featuresOptions`. Beside it sit a token, a session name and a user name:

```javascript
const config = {
  videoSDKJWT: "YOUR_JWT",
  sessionName: "test-session",
  userName: "User",
  featuresOptions: {
    video: { enable: true },
    audio: { enable: true }
  }
};
```

Each of the three string values is only a stand-in. This is the minimal configuration for the Zoom Video SDK UI Toolkit given in the `ui-toolkit/web` skill of the partner-built Zoom plugin for Claude.